**Q: TypeScript shop here. Is the `ant` CLI the only ready-made worker for Managed Agents self-hosted sandboxes?**

No. Prebuilt environment workers ship in four places: the `ant` CLI, the Python SDK, the TypeScript SDK, and the Go SDK. An environment worker is the process on your infrastructure that claims queued Claude Managed Agents sessions, runs their tool calls locally, and posts results back, so the TypeScript SDK gives you one in your own language.

If a sandbox provider supplies your compute, look at what it publishes too: Cloudflare, Daytona, and Modal are among the providers with their own platform guides. One exception applies to this beta feature. On Claude Models on Google Cloud (Anthropic managed), you write your own worker against the Environments Work endpoints.